# How Claude Code hook configuration is organized

A hook in Claude Code is something you define that runs automatically at a specific point in a session. Hooks are written in JSON settings files, nested three levels deep:

1. The **hook event** is the lifecycle point to respond to, such as `PreToolUse` or `Stop`.
2. The **matcher group** is the filter that decides when the hook fires, for example "for the Bash tool".
3. One or more **hook handlers** do the work when the group matches. A handler is a shell command, an HTTP endpoint, an MCP tool, a prompt, or an agent.

The place where you define a hook determines how far it reaches and who else gets it.

| Location | Scope | Shareable |
| :- | :- | :- |
| `~/.claude/settings.json` | All your projects | No, it stays on your machine |
| `.claude/settings.json` | One project | Yes, by committing it to the repo |
| `.claude/settings.local.json` | One project | No, gitignored when Claude Code saves a setting to it |
| Managed policy settings | The whole organization | Yes, controlled by admins |
| A plugin's `hooks/hooks.json` | When the plugin is enabled | Yes, bundled with the plugin |
| Skill frontmatter | Governed by the rules for hooks in skills | Yes, in the skill file |
| Subagent frontmatter | While that subagent is running | Yes, in the subagent file |

Settings levels combine rather than replace one another. Hooks in user, project, and local settings are added alongside managed hooks and do not remove them. An administrator who wants to block user, project, and local hooks turns on `allowManagedHooksOnly` in managed settings.